Every month, the office manager at a web agency collects a dozen separate receipts, because each developer pays for a personal Claude subscription and claims it back. The developers also want to keep using Claude in the browser as well as in the terminal.

Claude for Teams and Claude for Enterprise provide the best experience for organizations using Claude Code. Team members get access to both Claude Code and Claude on the web, and the organization gets centralized billing and team management in place of scattered receipts.

Claude for Teams is self-service and best for smaller teams, while Claude for Enterprise is best for larger organizations and starts with contacting sales. An agency of twelve would subscribe to Claude for Teams and invite everyone from the admin dashboard. Each person then installs Claude Code and logs in with the claude.ai account the admin invited.